A laundromat-chain chatbot vendor has one shared secrets folder that the web app, the analytics jobs, and the token renewal worker can all read. It is the easiest place to drop each chain's Claude credentials.

For Linked billing on Claude Platform, where each customer has OAuth tokens that bill them, the storage should be narrower. Keep four values per customer in a secret store: the access token, the refresh token, and the expiry time of each. Only the service that refreshes the tokens should be able to read that store. The reason is financial: anyone who holds a chain's access token can bill that chain until it expires, up to 1 hour. The vendor creates a separate store and grants read access to the renewal worker alone. Claude Platform OAuth is a Beta Service, so details can change.